**Q: I want to swap the bucket for just one region in a user profile's Google data controls on the beta Claude API. I assume I have to resend every region and both controls, or the ones I skip get wiped. Right?**

No. The "Update Google-Managed Data Controls" endpoint leaves alone whatever you omit: controls and regions left out of the request stay as they are.

```
POST /v1/user_profiles/{user_profile_id}/providers/google/data_controls
```

This beta endpoint turns a control on or off, or changes the key or bucket set for a region, for Claude on Google Cloud's Agent Platform. In your case, the request only needs to address the `storage` (customer-owned storage) control for the region you are changing. The `cmek` (customer-managed encryption key) control and the other regions keep their current settings.